A designer reviewing a new video consultation page scrolls down and finds her own camera feed floating far below the footer, while the neat tile meant to hold it sits empty. In apps built on the Zoom Video SDK for web, the Zoom plugin's troubleshooting guide traces this to a mismatch between the container's CSS or DOM and the elements that the SDK inserts.

The fix has two parts. Mount SDK video inside `video-player-container`, and give its child `video-player`, `canvas` and `video` elements explicit sizing so they fill the tile:

```css
video-player-container video-player,
video-player-container canvas,
video-player-container video {
  width: 100%;
  height: 100%;
  display: block;
}
```